**`projectsEnabled` (Claude Desktop, third-party deployments)**

`projectsEnabled` is a setting that Claude Desktop v4.4212.0 (2026-10-29) added for third-party (3P) deployments. Setting it to `false` hides projects in Chat and in Cowork. Hiding is not deletion: the projects are kept, and they come back when the setting is turned on again.